# From a class to a schema: structured outputs in the C#, Java and PHP SDKs

With JSON outputs, a structured outputs feature of the Claude API, a request carries a JSON schema and Claude answers with JSON that follows it. Developers working in C#, Java or PHP can describe the structure as a class and let the Claude SDK derive the schema. The three SDKs differ in what the class must look like, how it is handed over, and what happens to the schema next.

**What qualifies as a schema type.** C# accepts a plain class or record. Java asks that the class be declared at top level or nested with `static`. In PHP, the class implements `Anthropic\Lib\Contracts\StructuredOutputModel` and uses `Anthropic\Lib\Concerns\StructuredOutputModelTrait`, and its PHP 8 property types supply the information for the schema.

**How the type reaches the request.** For a type named `Invoice`, the relevant fragments are these:

| SDK | Fragment |
|---|---|
| C# | `client.Messages.Create<Invoice>(new MessageCreateParams { ... })` |
| Java | `MessageCreateParams.builder()...outputConfig(Invoice.class).build()` |
| PHP | `$client->messages->create(..., outputConfig: ['format' => Invoice::class])` |

C# uses a generic overload, so the type argument selects the schema. In Java the builder's product becomes a `StructuredMessageCreateParams<Invoice>`, and sending it through `client.messages().create(params)` yields a `StructuredMessage<Invoice>`.

**What the SDK does with the derived schema.** Both C# and PHP transform it. The C# SDK later parses every text block back into `Invoice`, and the PHP SDK hands back a typed `Invoice` from `$message->parsedOutput()` when parsing succeeds. Java is the exception among the three. In place of a transformation it runs local validation, which refuses constraints that the API doesn't support. A team carrying a data model from C# or PHP into Java should check its constraints against what the API supports.